A header sent by a Claude Tag Bundle credential can have a name of up to 128 bytes and a value of up to 8,192 bytes. The value is supplied in full, scheme included, as `Bearer sk_...` illustrates, and the API never returns it. The `BetaClaudeTagBundleCredentialHeader` object carries `name` alone. The object that holds both `name` and `value` in Anthropic's beta organization API is `BetaClaudeTagBundleCredentialHeaderParam`.